A ferry operator's timetable agent needs to run Python against files on the company's own machines, and the project lead asks what extra work that choice creates. Claude Managed Agents supports this through a `self_hosted` environment: Anthropic keeps running the agent loop, while tools execute in a container that the operator controls.

The security work then falls to the operator's team:

- Harden the container: run non-root, use a read-only root filesystem, drop capabilities.
- Restrict the sandbox's outbound traffic, because no restriction exists by default.
- Store and rotate `ANTHROPIC_ENVIRONMENT_KEY`, the worker's credential for the environment's work queue.
- Give the tool process the least privilege that it needs.
- Decide how long logs are kept and what gets redacted from them.

Should the agent ever run untrusted code, one more task applies: create one workspace and one environment for each trust boundary.